**What exactly is Code with Claude? A colleague mentioned it and I couldn't tell if it's a product or a conference.**

It's an event, or more precisely a series of them. Code with Claude is the name of a series of developer events that Anthropic hosts. Anthropic describes the format as a day made up of three things: hands-on workshops, live demos of new capabilities, and conversations with the teams behind Claude. The series has been scheduled in several cities. Anthropic announced events in San Francisco (May 6), London (19 May) and Tokyo (10 June), and the Tokyo one was dated 10 June 2026.